EvenUp's customers include a California firm with 1,500+ active cases, 250 of them in litigation at any given time, that ran its entire demand-writing function through one person. After adopting EvenUp, the firm cleared a 45-day backlog. Anthropic's case study reports that demands which took a month came to take about ten minutes and that attorney review moved 75% faster. The firm also sharpened arguments into mediation briefs with AI Drafts, EvenUp's Claude-supported drafting product, which helped settle a traumatic brain injury case well into six figures.